**Specification: a job tracker for async tool calls**

An application that uses async tools on the Claude Messages API answers slow tool calls with a `tool_result` marked `status: "running"` and owes Claude a later `tool_result` for each one. This specification describes the component that keeps those promises for an agent on `claude-opus-5-6`.

**Requirement 1: own the list of open calls.** The API does not say which calls are running, and its only knowledge of a call's state comes from the `messages` that it is sent. The tracker records each `tool_use_id` that got a running result and removes it once the final result, a `tool_result` without the running status, is in `messages`.

**Requirement 2: expect no signal from the API during a wait.** No connection stays open, and the API applies no timeout to a running call. A stuck job will not surface as an API timeout, so the tracker watches the job itself.

**Requirement 3: treat an ended turn as a pause.** Claude may have something to say to the user while a job runs, in which case it says it and calls no tool. The tracker leaves the job's entry in place, because the work is not over.

**Requirement 4: route each finished result by Claude's last response.**

| Claude's last response | Where the result goes |
| --- | --- |
| A call to the `wait` tool | Beside the result for `wait` |
| Calls to other tools | In the next message that the application sends |
| Text only, turn ended | In a new `user` message |

The `wait` tool in the first row is declared in `tools` as `{ "type": "wait_20261101", "name": "wait" }`.